**Run log with commentary: where eval spending goes on a hard workload**

Every cell (one Claude model tier at one effort level) costs money to evaluate. This log compares what the structured model × effort walk would run on a measured frontier-hard eval with what the real migration program ran. The floor is the pre-registered minimum score, and the incumbent is the passing cell that later candidates must undercut on cost.

| Cell | The walk | What is known |
|---|---|---|
| Entry tier, low effort | Runs first | Failed the floor |
| Entry tier, medium effort | Runs twice before promotion | Passed one point over the floor, inside the noise bar |
| Mid tier, low effort | Runs after stepping down | Never run by the real program |
| Mid tier, medium effort | Runs if the low cell fails, then the walk stops | Cheaper than the incumbent, failed badly |
| Mid tier, high effort | Pruned without a run | Priced above the incumbent |

Two rows show the difference in spending. The real program skipped the mid tier's low-effort cell, although that cell was projected cheaper than the cells the program did fire. It also paid for the mid tier's high-effort cell and learned only that this cell cost more than the incumbent. The walk reverses both choices: once an incumbent exists, it enters only cells projected under the incumbent's cost.

The mid tier's medium-effort row is a legitimate probe with a negative result. A lower price admitted it to the test, and its poor score kept the higher tier's medium-effort cell in place.

The fourth row is conditional. Because the low-effort probe was never fired, its result is unknown, and the step to the right describes what the walk would do on a fail.